**Q: I'm brand new to Zoom development and I'm filling in my `.env` file for the Zoom UI Toolkit. I see blanks for a Video SDK key and secret, but where on earth do I get those values?**

Both come from the same place in Zoom Marketplace. The UI Toolkit environment-variables reference in the Zoom plugin, a partner-built Claude plugin in Anthropic's knowledge-work-plugins repository, gives this path for `ZOOM_VIDEO_SDK_KEY` and for `ZOOM_VIDEO_SDK_SECRET`:

Zoom Marketplace -> Video SDK app -> App Credentials

Open your Video SDK app in Zoom Marketplace, go to App Credentials, and copy the two values into your `.env` file. Both are required. The secret is for server-side token/signature generation, so keep it off the client.